# Support playbook: tickets from people who log in with Claude

These entries help a support team whose product offers signing in with Claude, a Beta Service. Each pairs a complaint with the platform behavior that may explain it.

**"I never got the receipt."** Look at the stored address. The ID token's `email` claim can be an Apple relay address on `privaterelay.appleid.com` or `private.icloud.com`, and the app's messages might not reach it. Ask for a contact address.

**"Logging in on my phone disconnected my desktop."** When two sign-ins both have the `offline_access` scope and only sign-in scopes, the later one can end the earlier one's tokens, on any device. The earlier refresh token stops at the code exchange, and the earlier access token follows within a few minutes.

**"Your other product doesn't know me."** If the two products are separate OAuth apps, each receives its own `sub`, the stable identifier for a Claude account within one app. The values differ even when one company owns both apps.

**"Why is my email marked unverified?"** With the `email` scope, `email_verified` is `true` after three kinds of Claude sign-in: Google, when Google reports the address as verified; the organization's single sign-on, when the address is on one of its verified domains; and a link or code that Anthropic emailed to the address and the person used to sign in.

**"Which login method did I use?"** The `amr` claim narrows it down without naming a provider. It is an array with one value. `fed` stands for Google, Apple, Microsoft, or single sign-on, and `otp` stands for an emailed sign-in link, a sign-in code, or an organization invite link. For other methods the claim is absent.